`build-zoom-rest-api-app` is a reference skill for the Zoom REST API, and it also appears under the slash name `/build-zoom-rest-api-app`. It lives at `skills/rest-api/SKILL.md` in the partner-built Zoom plugin, a Claude plugin in Anthropic's knowledge-work-plugins GitHub repository. Its description sets a condition on its use: it applies after an API-based workflow has been chosen. From that point it covers endpoint selection, resource-management patterns, OAuth requirements, rate-limit awareness and API error debugging.